**Should I unlink a customer before sending them back through approval?**

*New to Linked billing. When a fix calls for the customer to "approve again," I assume that I unlink them and create a fresh profile first?*

Do neither. In Linked billing, the Claude Platform beta in which customers pay for your product's Claude usage through their own Claude organization, "approve again" means sending the customer through the same approval as when they first linked. You use their existing user profile, and you leave them linked while you do it.

"Link again" is a separate term. It points to the procedure for linking a customer again, which covers each case. Check which term a fix uses: adding a refresh token calls for approving again, while recovering from an archived operator service account calls for linking again.